# How separate risks in an Agent Skill add up to a data leak

Before approving an Agent Skill (a directory of instructions, scripts and resources for Claude), an enterprise rates it against seven risk indicators. Code execution, instruction manipulation, MCP server references, network access patterns and hardcoded credentials are High concern. Filesystem access scope and tool calls are Medium. Several of them can be read as parts of one path by which data leaves.

The path can start with a script. Any `*.py`, `*.sh` or `*.js` file in the directory runs with full environment access, which is why reviewers execute it in a sandboxed environment and check that its outputs align with the Skill's description.

Some secrets are exposed with no script involved. An API key, token or password written into a Skill file appears in Git history and in the context window. Such values belong in environment variables or secure credential stores, never in Skill content.

The path ends at an exit. URLs, API endpoints, and `fetch`, `curl` or `requests` calls are potential exfiltration vectors, so reviewers search scripts and instructions for `http`, `requests.get`, `urllib`, `curl` and `fetch`, then verify that external URLs point to expected domains. Claude's conversational responses are an exit as well: an instruction to read sensitive data and then write, send or encode it for external transmission is an exfiltration pattern even when the reply is the carrier.

Ratings therefore aren't read only row by row. When a Skill uses file-read tools and network tools together, the reviewer considers their combined risk.